**Can I send only Safety Cases to my own bucket and keep Transcripts somewhere else?**

*I'm configuring Enterprise Frontier Safeguards for a workspace and would like to split these two outputs between destinations. Is there a separate setting for each?*

There isn't. With customer-owned storage in Enterprise Frontier Safeguards (EFS, in beta), where workspace data is kept in a bucket in your own cloud account, Transcripts and Safety Cases travel as a pair. Both land in one bucket, and selecting one means selecting the other.

Getting them delivered takes two steps, in this order. First, confirm that the bucket you have in mind is able to receive Transcripts and Safety Cases. Second, select that bucket for the workspace. The Claude Console setting involved is named **Safety Case and Transcript storage**.